**After Claude Code compacts a long conversation, does Claude still get told which skills exist? And can I see what tools were used before the compaction?**

Claude Code 2.1.304 addressed both. Compaction was changed so that Claude is sent the skill list again afterwards. For the tools, open the transcript view with Ctrl+O: the compaction summary there now includes the names of the tools that were called earlier.

A related change in the same release affects `/reload-skills`. From 2.1.304 that command sends only the skills that are new or have changed.